`for _ in range(max_iterations)` is the line that bounds `sampling_loop`, Anthropic's sample Python SDK agent loop for Claude's computer use tool (`computer_toolset_20260801`):

```python
def sampling_loop(model: str, messages: list[MessageParam], max_iterations: int = 10):
    for _ in range(max_iterations):
        ...
```

With the default value, the loop makes at most 10 passes. The cap guards against a potential infinite loop, which could result in unexpected API costs. The loop's other ending comes when Claude responds without requesting any tools, which marks the task as complete.